Paper still arrives even at a fully digital bank. A mailroom supervisor whose team opens envelopes, works out what each letter is about and passes it along asked whether AI could take on any of that sorting. Anthropic's customer story about N26 describes such a use. At N26, Claude processes incoming physical claim letters. It does two things with them: it classifies the documents, and it initiates appropriate actions within the relevant teams. Document classification was one of the manual, time-consuming tasks that N26's teams had been spending more and more time on as the bank grew across European markets. N26 had selected Claude partly for its multimodal capabilities, and claim letter processing is among the more than 15 internal applications it has built since 2024.